**`serialize_subgraph` in the Claude Cookbook knowledge graph guide**

`serialize_subgraph(center, hops=2)` is a Python function that turns the neighborhood of one node in the notebook's in-memory graph `G` into text for a Claude prompt. It begins at `center`. On each hop it collects the successors and predecessors of every frontier node, meaning the nodes newly reached in the previous step. It then takes the subgraph of all collected nodes and returns one line per edge, deduplicated, sorted and joined by newlines.

```python
def serialize_subgraph(center: str, hops: int = 2) -> str:
    nodes = {center}
    frontier = {center}
    for _ in range(hops):
        nxt = set()
        for n in frontier:
            nxt |= set(G.successors(n)) | set(G.predecessors(n))
        frontier = nxt - nodes
        nodes |= frontier
    sub = G.subgraph(nodes)
    lines = [f"({s}) --[{d['predicate']}]--> ({t})" for s, t, d in sub.edges(data=True)]
    return "\n".join(sorted(set(lines)))
```